**Q: Brand new here. How do I start a month-end close with the month-end-prep skill in Anthropic's small-business plugin, and will it race ahead without me?**

Connect your bookkeeping ledger and at least one payment processor, then say "let's close the month." The skill tells Claude to work through the checklist steps in order and to pause for your input at each gate. Every step has a completion state, and Claude is instructed not to advance until the current step is settled. When a connector is missing, the instruction is to ask you for a CSV export of that data, so a step is not silently skipped.